A backend developer at a small logistics company spends most of her day in Claude Code. Her team's web services pass through many stages between first design and published reference pages, and she wants one add-on that covers the whole span instead of a single step.

The Postman plugin, listed in the Claude plugin marketplace, is aimed at that need. A plugin is an add-on installed from that marketplace, and this one's listing describes it as "Full API lifecycle management for Claude Code." The work it names runs from syncing collections and generating client code through to publishing docs and auditing security.

She also wants to know what the plugin runs on before she installs it. The listing says it is powered by the Postman MCP Server. The plugin's page is at https://claude.com/marketplace/plugins/postman, and it includes a "View source" link to the plugin source.